`--max-budget-usd` sets a budget cap on a non-interactive Claude Code run (`claude -p`), and it also affects background work. Such a run normally can stay open after Claude's turn to wait for work that Claude started, such as background commands, subagents and workflows, and Monitor watches. If the run reaches the cap, Claude Code stops the remaining background work instead of waiting for it.